**Timing rules for a default workspace move**

A Linked billing app's default workspace, where requests with customers' own access tokens run, has two timing rules when it's moved. Archive the earlier workspace only as the last step, and only if it's no longer needed, because archiving revokes its customers' OAuth tokens. Also wait a few minutes after saving the new workspace before refreshing: a refresh made before the change reaches `auth.claude.com` can return tokens that still run in the earlier workspace. Linked billing is in beta under Claude Platform OAuth.